**Attributes of `items` in `anthropic_service_accounts`**

`items` is the read-only list returned by the `anthropic_service_accounts` data source of the Anthropic Terraform provider. Each entry represents a service account and has ten attributes, all of them read-only Strings:

- `id`
- `name`
- `description`
- `organization_role`
- `created_at`
- `created_by_actor_id`
- `updated_at`
- `updated_by_actor_id`
- `archived_at`
- `archived_by_actor_id`

The timestamps are Strings too, as are the actor IDs.